**Anthropic C# SDK 13.24.0: new models and `schema_enforcement_failed`**

Version 13.24.0 of the Anthropic C# SDK, released on 2026-12-21, added two model names, `claude-opus-5-6` and `claude-sonnet-5-6`. It also added the `schema_enforcement_failed` stop reason and thinking titles (beta). The `schema_enforcement_failed` value reached a second place one day later, when version 13.25.0 (2026-12-22) added it to the beta `stop_details` types.